**One run got cut off mid-answer. Should my hillclimb adapter give it zeros on every metric?**

Leave the scores empty and mark the run instead. In the hillclimb state schema (v2), a `RepResult` (one run of a case in `state.json`) includes `status` only when the run is not `'ok'`, and `'truncated'` is one such value. Whenever `status` is present, `scores` is `{}`.

```json
"v1": [
  { "rep": 0, "scores": { "pass": 1 } },
  { "rep": 1, "status": "truncated", "scores": {} }
]
```

Rep 0 finished normally, so it has no `status` key at all. Truncated rows are counted in the variant's `errors` object, which the report shows as a "WARNING N not scored" badge and never includes in the means.